Small subagents reduce latency in a Claude API agent when a task splits into independent lookups or checks. A subagent is a separate Messages API request that sees only the context it is given and returns its answer to the main agent, so each one should receive just what its piece of work needs. In the Claude Cookbook's November 2026 latency demo, the Haiku 5.5 subagents got the claim record and one question each. The underwriting manual went only to the Opus 5.5 orchestrator, the agent making the decision, because the subagents did nothing more than look up facts.